Telling Claude in plain words which tool to call is how the sentiment and classification examples of the Claude Cookbook recipe on structured JSON with tool use (April 3, 2024) request their output. Each Python prompt first encloses the material to analyze in an XML tag, `<text>` for sentiment and `<document>` for classification, and follows it with an instruction naming the tool. The `client.messages.create` calls in both examples leave out `tool_choice`.

```python
query = f"""
<document>
{text}
</document>
Use the print_classification tool. The categories can be Politics, Sports, Technology, Entertainment, Business.
"""
```